**How usage limits work in the Claude apps**

Claude plans cap usage over two time spans. A plan has a weekly limit, and it also has a five-hour session limit unless the account is a verified Ultra account. Some plans add a further weekly limit that applies specifically to Fable.

Claude gives notice before any of these limits is hit. The warning reads "Approaching session limit" or "Approaching weekly limit." When a percentage is available, the warning reports it instead, as in "You've used X% of your weekly limit."

What happens at the limit itself depends on usage credits, a pay-as-you-go option that paid plans can enable in Usage settings.

Without usage credits, the user gets an error that states when Claude can be used again. The session version is "5-hour limit reached - resets [time]", and the weekly version is "You've reached your weekly limit. It resets [day] at [time]."

With usage credits enabled on a paid plan, neither a five-hour session limit nor any weekly limit interrupts the work. Requests move to pay-as-you-go pricing, and a notice appears in place of the error: "5-hour limit resets [time] - continuing with usage credits" or "Now using credits. Your plan limit resets [day] at [time]". This continuation has its own boundaries. Requests keep working until the monthly spend limit is reached, or until the usage credit balance is exhausted while auto-reload is off.

The two session messages look alike, so the wording deserves attention. "Limit reached" means waiting for the reset time, while "continuing with usage credits" means requests are still being answered at pay-as-you-go pricing.